A technical writer has been asked to explain to her company's on-call engineers how to read the map of connected systems that their setup tool produces. She needs a sample that shows the layout.

The fictional run1-webshop example in anthropics/oncall-kit supplies one in `examples/run1-webshop/STACK.md`. The file centers on a table with four columns: Capability, Bound to, Probe result and Notes. One row looks like this:

```markdown
| Capability | Bound to | Probe result | Notes |
|---|---|---|---|
| `logs` | the CloudWatch Logs connection | ✅ ran a test query | groups: /svc/checkout, /svc/webhook-relay |
```

Two sections follow the table. "Gaps" lists what failed or is missing, with each item's consequence. "Access posture" states which bindings are read-only. She can describe the file in that order: table first, then Gaps, then Access posture.